While testing a language-tutoring app on Claude Opus 5.5, a developer trims old student messages to keep conversations short. She wants her test suite to fail dependably whenever that trimming invalidates the model's earlier reasoning.

On Claude Opus 5.5, Claude Fable 5.1, and Claude Mythos 5.1 outside the Claude API, Vertex and Foundry, the history-editing check (a 400 raised when the system prompt, tools, or an earlier message changed since a thinking block was produced) depends on a setting. With `thinking.block_binding.prefix_mismatch_behavior` unset, a failing request possibly gets the 400. With the value `"error"`, it always does. For dependable tests she sends the beta header `thinking-binding-controls-2026-08-01`, which the field requires, and this parameter:

```json
"thinking": {
  "type": "adaptive",
  "block_binding": {"prefix_mismatch_behavior": "error"}
}
```

A passing request with the field unset does not show that her trimming is safe on these models.